`allowed_hosts` acts as a gate for both web tools when a Claude Managed Agents environment has `limited` networking. For `web_fetch`, a URL whose host is not matched produces an error result. For `web_search`, results from unmatched hosts are left out of what the agent receives. If the list contains no hosts at all, fetching yields no page and searching yields no result. These effects belong to `limited` networking only; `unrestricted` networking and self-hosted environments do not limit the two tools.